A museum's audio-guide assistant on Claude Haiku 4.5 repeats the same 1,500-token instructions on every call. It never gets the discount for repeated text, and a developer is considering padding the prompt with filler.

Prompt caching reuses repeated context, but only when a prompt reaches the model's minimum cacheable prompt length. That minimum is 4,096 tokens on Claude Haiku 4.5 and 512 tokens on Claude Haiku 5.5. The museum's prompt falls under the first threshold and clears the second.

Anthropic saw the effect in its October 7, 2026 Claude Managed Agents run: Claude Haiku 4.5 did not cache 80% of its requests, each of which had a prompt of about 4,100 tokens or fewer. The developer can test the unpadded prompt on Claude Haiku 5.5, comparing cost per completed task on the museum's own questions before switching.